**Worked example: deriving a pre-warm call from a production request**

Suppose a voice assistant calls `claude-opus-5-6` through the Claude API. Its production requests use adaptive thinking, high effort, streaming, an `output_config.format` value and a large system prompt. The team wants the first caller after each deploy to avoid the latency of a cache miss, so it adds a pre-warm: a `max_tokens: 0` request that writes the prompt cache and generates no output.

The work consists of sorting each production field into "copy" or "leave out".

*Copy exactly.* For adaptive-thinking traffic, the pre-warm sends the same `thinking` and `effort` values as the real requests. Here that means `{"type": "adaptive"}` and `"high"`; a service with other values would send its own.

*Leave out.* `max_tokens: 0` returns an `invalid_request_error` in each of these combinations:

- `stream: true`
- `thinking.type: "enabled"`
- `output_config.format`
- `tool_choice` set to `{"type":"tool"}` or `{"type":"any"}`
- submission inside a Message Batches request

The `output_config` object therefore gets split. Its `effort` key stays, while its `format` key has to go. Streaming is dropped as well. Had production used either of the two listed `tool_choice` values, that field would be removed too.

The result in the Python SDK:

```python
client.messages.create(
    model="claude-opus-5-6",
    max_tokens=0,
    thinking={"type": "adaptive"},
    output_config={"effort": "high"},  # effort only, no format
    system=[{
        "type": "text",
        "text": SYSTEM_PROMPT,
        "cache_control": {"type": "ephemeral"},
    }],
    messages=[{"role": "user", "content": "warmup"}],
)
```

The string `"warmup"` is a placeholder. Any non-whitespace text works, since it is read during prefill and never answered.